# Design note: where an MCP server keeps context between elicitation rounds

**Problem.** A Model Context Protocol (MCP) server may need several answers from a user before it can finish a tool call, and successive requests may reach different server instances. An answer given in round one has to be available in round two.

**Approach.** SEP-2322, Multi Round-Trip Requests (created 2026-02-03), routes that context through the client for ephemeral tools, meaning tools that accumulate no server-side state. The server attaches a `requestState` string to its `input_required` result, and the client returns it, uninterpreted, on the next retry. The proposal is Final and preserved as accepted; later protocol changes appear in the current specification.

**Illustration.** An Azure DevOps `update_work_item` tool sets a Bug to "Resolved". Custom rules demand a Resolution, and for "Duplicate" also a link to the original item, so the server elicits the fields in turn. After learning the resolution, it encodes that value into `requestState` while asking for the link. The client's following retry does not repeat the resolution; alongside the tool name and arguments, `params` holds:

```json
"inputResponses": {
  "duplicate_of": {
    "action": "accept",
    "content": { "duplicateOfId": 4301 }
  }
},
"requestState": "eyJyZXNvbHV0aW9uIjoiRHVwbGljYXRlIn0..."
```

The instance receiving this request assembles the update from what arrived with it. Decoding `requestState` yields the resolution, reading `inputResponses` yields work item 4301, and with every required field present it returns `"resultType": "complete"`.

**Consequences.** Nothing is held in server memory or persisted between rounds, so the final update runs without server-side storage. Any instance can serve any single round, because the instance handling a retry needs no information beyond what is in that request.